**Q: Claude Code refuses to start with the file I pass to `--settings`. It has a JSON typo, sure, but its `sandbox` block only switches the sandbox off, so why would that be fatal?**

What the key says doesn't matter, only that it's there. Claude Code 2.1.323 (November 12, 2026) changed start-up to stop when two conditions hold together: the `--settings` file isn't valid JSON, and it has a `sandbox` key. A `sandbox` key that turns the sandbox off triggers the stop just as one that turns it on does. Correct the typo so the file parses as valid JSON, then launch Claude Code again.